**When the token alone isn't enough**

Resuming a paused Claude API turn normally means returning the complete blocks and the resumption token. One case calls for an extra value: the container ID. An application using Resumable Messages (beta) should check the responses of the turn, and once one of them has returned a `container`, it includes that ID in the request that carries the token.